An investment director at a university endowment oversees commitments to many private funds and wants one tool in Claude for monitoring them, rather than separate workflows for each question. The Chronograph LP plugin, listed in the Claude marketplace, is built for this kind of team. LP stands for limited partner, the investor in a private capital fund, and GP is the fund manager.

The plugin provides portfolio monitoring and analytics for private capital LP teams in four areas: cashflow forecasting, commitment pacing, look-through exposure scans and GP-meeting prep. All of it runs against the user's own Chronograph data, so it suits the endowment if its portfolio is held in Chronograph. The director installs it from the Chronograph LP marketplace listing with the "Add to Claude" button.